`ReconnectingWebSocket` is the example class through which the Zoom plugin's WebSocket guide, in Anthropic's knowledge-work-plugins repository, recommends exponential backoff with jitter. Backoff doubles the base wait with each attempt, and jitter adds a random amount of up to 1000 milliseconds. The base delay is 1 second, the maximum delay is 30 seconds, and the class makes at most 10 reconnection attempts.

```javascript
// Exponential backoff with jitter
const delay = Math.min(
  this.baseDelay * Math.pow(2, this.reconnectAttempts) + Math.random() * 1000,
  this.maxDelay
);
```